A logistics startup has uploaded a shipment table with `client.beta.files.upload` and holds the returned `file` object. Its route-planning agent is supposed to read the table at `/data.csv`, yet the code that starts the session never mentions the upload.

In Claude Managed Agents, an uploaded file reaches a session by being mounted, meaning placed at a path in that session. The Python SDK does this through the `resources` parameter of `client.beta.sessions.create`, passed alongside `agent` and `environment_id`. Here `agent` and `environment` were created earlier:

```python
session = client.beta.sessions.create(
    agent={"type": "agent", "id": agent.id, "version": agent.version},
    environment_id=environment.id,
    async_tools={"type": "enabled"},
    resources=[{"type": "file", "file_id": file.id, "mount_path": "/data.csv"}],
)
```

The resource entry has three keys. `type` is `"file"`, `file_id` is the ID from the upload, and `mount_path` says where the file appears.